**Latency target forces me onto `low` effort with Claude Sonnet 5, but multistep scheduling questions get shallow answers. Options?**

**Answer:** The preferred fix for shallow reasoning on complex problems is to raise the effort parameter, which governs intelligence versus token spend, to `high` or `xhigh` instead of prompting around the issue. That also applies to hard workloads that under-think at `medium`: raising effort is the first lever. Check whether those scheduling requests can tolerate a higher level. If latency really does hold you at `low`, add targeted guidance to the prompt:

```text
This task involves multistep reasoning. Think carefully through the problem before responding.
```